An analyst at a hedge fund holds separate notes on eight rivals of a payroll software company. Her manager wants to know where the company stands among them, and the notes do not yet say.

The last two parts of Step 4 (Competitive Intelligence) in the initiating-coverage skill's company research workflow turn such notes into a comparison. Anthropic publishes the skill in its anthropics/financial-services repository on GitHub.

First comes a competitive framework. It maps the competitors on key dimensions such as price, features and scale, identifies the company's competitive advantages, notes its vulnerabilities, and assesses switching costs and network effects. Next, the insights are documented as answers to four questions: who the market leaders are, where this company ranks, what its unique differentiators are, and what competitive threats it faces. The second question is the one her manager asked.